**Splitting lookups from decisions to lower Claude API latency**

A claim decision may rest on a few facts from the record, such as the reporting delay, the number of prior claims, and whether a police report exists. Finding those facts does not require the large reference document, so separate requests to a faster, cheaper model can fetch them side by side while the manual goes only to the model that decides. A Claude Cookbook demo dated November 2, 2026 used Haiku 5.5 subagents for the lookups and Opus 5.5 as the deciding main agent, and it checked the answers to guard against lost accuracy.